**Writing GraphQL variables for TRES swap repricing**

A filter key such as `timestamp_Gte` has to be written that way and not as `timestamp_gte`, because variable keys and nested input fields must be camelCase in these calls. The calls themselves are GraphQL requests sent with the `execute` tool on the `user-tres-finance` MCP server, so the TRES Finance MCP connector must be available. These requirements belong to the tres-asc845-swap-reprice-skill in the TRES Finance plugin for Claude Code.